A ferry operator's travel assistant labels each answer with the timetable notice it relied on. The team plans to move from `claude-opus-4-8` to `claude-opus-5-6` and worries that the labels will force them to pin the older model.

No pinning is needed. The labels come from search result content blocks, in which each notice is sent as a `search_result` with a `source`, a `title` and text `content`, and citations are enabled. This stable feature is available on every model, both of these included, and each listed pairing of API and platform has the status Available for all models.

What varies is the API and platform. The Messages API is listed on all seven supported platforms. Managed Agents is listed on the Claude API, Claude Platform on AWS and Claude Models on Google Cloud (Anthropic managed), where the blocks go only in tool results and `agent.message` events lack citations.